No setup step stands between a Claude Code user and current Claude API reference material. If the open project imports an Anthropic SDK, or the user requests help building something with the Claude API, Claude Code turns on the relevant skill without being told. A user who prefers to call it explicitly can enter `/claude-api`. The bundled Agent Skill behind both routes is named `claude-api`, and it comes with Claude Code itself.